**`--plugin-dir` with a folder of plugins in Claude Code**

`--plugin-dir` gained the ability to take a folder that holds several plugins in Claude Code 2.1.265 (September 8, 2026). Each child folder that contains a manifest is loaded. Child folders that are added or removed while Claude Code is running are picked up.

```bash
claude --plugin-dir ./my-plugins
```

In this example, `./my-plugins` stands for the parent folder whose children are the plugins.